# Troubleshooting: `"thinking.type.enabled" is not supported for this model`

**Symptom.** Messages API code that ran on Claude Opus 4.6, 4.5 or 4.1 fails with a 400 error after the model ID changes to `claude-opus-5-6`:

```text
"thinking.type.enabled" is not supported for this model. Use "thinking.type.adaptive" and "output_config.effort" to control thinking behavior.
```

**Cause.** The request sets a thinking budget, written as `thinking: {"type": "enabled", "budget_tokens": N}`. Claude Opus 5.6 rejects budgets.

**Fix.** Switch the type to `"adaptive"` and let an effort level, which controls how much the model thinks, take the budget's place. In the Python SDK, this call for Claude Opus 4.6:

```python
client.messages.create(
    model="claude-opus-4-6",
    max_tokens=16000,
    thinking={"type": "enabled", "budget_tokens": 10000},
    messages=[{"role": "user", "content": "..."}],
)
```

becomes this call for Claude Opus 5.6:

```python
client.messages.create(
    model="claude-opus-5-6",
    max_tokens=16000,
    thinking={"type": "adaptive"},
    output_config={"effort": "medium"},  # or "max", "xhigh", "high", "low"
    messages=[{"role": "user", "content": "..."}],
)
```

Don't try to convert the old `budget_tokens` number into a level. Begin with `medium`, then compare several levels on your own tasks.

**Follow-up symptom: the request works, but the reasoning is gone.** With thinking on, Claude Opus 4.6, 4.5 and 4.1 summarize their reasoning by default. Claude Opus 5.6 returns empty `thinking` blocks by default, and nothing signals the change. Reasoning summaries come back when you set `display` to `"summarized"`:

```python
thinking = {
    "type": "adaptive",
    "display": "summarized",
}
```

This value returns two kinds of summary mixed together: summaries of the reasoning, and summaries of progress updates, meaning text between tool calls that is longer than a sentence or two.